**Which event should carry a link to the agent?**

*Terse version: Claude Managed Agents, async tools, custom tool returns a release-notes URL. The agent has to web fetch it. I return it in the tool result again, right?*

Use a `user.message` event instead. In the Claude Managed Agents beta (`managed-agents-2026-04-01`), a URL in a custom tool's result might not count as a URL that appeared in the session, so the tool result is not the channel to depend on. The procedure has two steps, in this order:

1. Check that the release-notes URL is a URL that you expect.
2. Send that URL to the session in a `user.message`.

The check is your job as the developer, and it comes before the message is sent.